**Our data is huge and full of personal information. How much of it should we copy for agent evals?**

Start small. Anthropic's December 14, 2026 article "Don't let infrastructure slow down your agent build" acknowledges that turning real business records into evaluation data can be hard in practice, especially with large data volumes and PII (personally identifiable information). Its recommendation has two parts. First, begin with only the tables that your process reads and writes. Second, agree with the data owners on two questions: how often those tables get copied, and who is allowed to see the copies. These frozen copies then supply realistic inputs and expected outputs for the test set.